Devon, an investment analyst supporting several advisors, thinks a buyout fund's reported return understates how well its companies might sell. He asks Claude to "recalculate IRR assuming a higher exit multiple" for a household's meeting brief.

Under the alts-brief skill in Anthropic's Claude for Financial Advisors plugin, recalculated or hypothetical performance is excluded. That covers Devon's request, a question like "what will NAV be next quarter," and similar ones. IRR is internal rate of return, and NAV is net asset value. The reason given is that these metrics are the platform's computed figures, and re-deriving them under different assumptions produces a number no system will stand behind. The skill tells Claude to say so plainly and then offer what the record does show. For Devon, that means figures such as the IRR, TVPI, DPI and RVPI that the alts platform itself reports for the fund.